**Q: Python Claude Agent SDK, Pydantic schema in `output_format`. How do I get a model instance back?**

Build it yourself from the result message with `model_validate`. While looping over the messages from `query()`, confirm three things: the message is a `ResultMessage`, its `is_error` attribute is false, and its `structured_output` field (the validated data that matches your schema) is present. Then pass that field to your model class.

```python
from pydantic import BaseModel
from claude_agent_sdk import ResultMessage

class FeaturePlan(BaseModel):
    feature_name: str
    summary: str

# inside the async for loop over query()
if (
    isinstance(message, ResultMessage)
    and not message.is_error
    and message.structured_output
):
    plan = FeaturePlan.model_validate(message.structured_output)
    print(plan.summary)
```

The returned `plan` is a fully typed `FeaturePlan`, so you can read attributes like `plan.feature_name` with type checking.